# Worked example: replacing a planned CLI step with a small Go program

An operations engineer wants a command that greets Claude on Amazon Bedrock's `bedrock-mantle` endpoint and prints the answer. The first idea is the `ant` CLI, but it doesn't sign requests for that endpoint. It can call `bedrock-runtime`, a different endpoint. For `bedrock-mantle` the choices are cURL and the SDK, and the engineer picks the Go SDK.

```go
import (
	"context"
	"fmt"

	"github.com/anthropics/anthropic-sdk-go/v2"
	"github.com/anthropics/anthropic-sdk-go/v2/bedrock"
)

func main() {
	client, err := bedrock.NewMantleClient(
		context.Background(),
		bedrock.MantleClientConfig{AWSRegion: "us-east-1"},
	)
	if err != nil {
		panic(err)
	}

	message, err := client.Messages.New(context.Background(), anthropic.MessageNewParams{
		Model:     "anthropic.claude-opus-5-5",
		MaxTokens: 1024,
		Messages: []anthropic.MessageParam{
			anthropic.NewUserMessage(anthropic.NewTextBlock("Hello, Claude")),
		},
	})
	if err != nil {
		panic(err)
	}

	for _, block := range message.Content {
		if textBlock, ok := block.AsAny().(anthropic.TextBlock); ok {
			fmt.Println(textBlock.Text)
			break
		}
	}
}
```

Two imports come from the SDK: the core module supplies the message types, and the `bedrock` package supplies the client. `bedrock.NewMantleClient` is Go's version of the dedicated Mantle client, which Python and TypeScript call `AnthropicBedrockMantle` and C# calls `AnthropicBedrockMantleClient`. The Go constructor returns an error along with the client, and the program checks it before sending anything.

The parameters match the Claude API's request body, because this endpoint accepts the same shape: `Model`, `MaxTokens` and `Messages` stand for `model`, `max_tokens` and `messages`. The region fills the placeholder in `https://bedrock-mantle.{region}.api.aws/anthropic/v1/messages`. Should the tool later need incremental output, the endpoint streams with standard SSE (server-sent events).